**Setting a time range in a Claude Cowork incident review prompt**

A time range in an incident review prompt tells Claude Cowork which tickets and deploys to consider. Both are bounded by the incident timestamps, through phrases such as "tickets from the impact window" and "deploys from the prior 24 hours." With those limits in place, the suspect list, meaning the changes that might be behind the incident, stays short and relevant.